Three call targets never take an "answer now, finish later" reply on the Claude Messages API. One is any server tool, another is any tool reached through the MCP connector, and the third is `wait`, the tool that Claude uses to pause until a slow result arrives. Such a reply is a running result, meaning a `tool_result` block with `status: "running"`, and a call that starts with one is an async call. Async tools, available on Claude Opus 4.8 and newer models, reserve running results for custom tools that the request defines.